**Where in the Claude Messages API reply do I see token counts and why it stopped?**

Look at `usage` and `stop_reason`. A response from `claude-opus-5-6` has this JSON shape:

```json
{
  "model": "claude-opus-5-6",
  "id": "msg_013mHbppMPd2PrVJzGMZPt2D",
  "type": "message",
  "role": "assistant",
  "content": [{"type": "text", "text": "..."}],
  "stop_reason": "end_turn",
  "stop_sequence": null,
  "stop_details": null,
  "usage": {"input_tokens": 21, "output_tokens": 305}
}
```

The `usage` object holds `input_tokens` and `output_tokens`. Next to `stop_reason`, which is `"end_turn"` here, sit `stop_sequence` and `stop_details`, both `null` in this example. The remaining fields describe the message: `model`, an `id` beginning with `msg_`, `type` set to `"message"` and `role` set to `"assistant"`. Claude's words are inside `content`, an array of blocks, where a text block carries them in `text`.